MCP allow rules in Claude Code were narrowed in version 2.1.299 (October 14, 2026) so that each rule reaches only the server it names. After the change, `mcp__a` stopped allowing a server named `a__b` or `a_`. A rule for a server is written with that server's whole normalized name:

```
mcp__<server>__*
```

Agent `tools:` lists changed in the same way and take only the named MCP server's tools. In such a list, a server whose name contains `__` is entered as `mcp__<whole name>__*`.